**Reasoning up front but none after results: identifying the thinking type**

Suppose every tool loop in a Claude API application opens with a thinking block, yet none ever follows a tool result. That pattern fits the deprecated extended thinking used without the beta it needs for thinking after results. A different pattern has thinking blocks appearing or not according to need, both ahead of the first call and following a result that calls for reasoning. Every model offering this second type can think after results, and the type is adaptive thinking.